"Just make it again with the same name, and nothing else has to change." That's the first suggestion in the chat when a knitting-pattern assistant's team realizes its Amazon S3 bucket has been deleted.

The shortcut is ruled out. A workspace had used the bucket as customer-owned storage for Enterprise Frontier Safeguards (EFS), a beta feature of Claude Platform. While its storage destination, the entry under **Storage destinations** on the Claude Console's Data retention page, is still listed, the old name must not be used to create the bucket again.

The team should set up a new bucket with a new name instead. If Anthropic has been unable to write the workspace's Sealed Safety Data for more than about an hour, the Anthropic account team also needs to be told at once.